**How many titles should I expect per block with `display: "titles"`?**

*Sizing a UI component for Claude's thinking, and I'm not streaming yet.*

It depends on the kind of block. With `thinking.display` set to `"titles"` in the Claude Messages API, a reasoning block holds zero or more thinking titles, provided that you stream the response. A progress update block holds one title at most. Your component therefore has to cope with none, one, or several, and you'll need streaming for the reasoning titles.

```json
{"thinking": {"type": "adaptive", "display": "titles"}}
```

Send the beta header `thinking-display-titles-2026-12-01` with the request, because this value requires it. Also allow for responses where Claude skips thinking, since those contain no thinking block at all.